**Loading tool schemas only when they are needed**

Agents on the Claude API often carry tools that most turns never use, and each schema takes up tokens in the prompt prefix. Those schemas can be held back until Claude asks for them by name, and loading them this way leaves the prompt cache intact. What stays rendered in the prefix is the set of tools left un-deferred, plus the one tool that finds the others. A tool is held back by setting `defer_loading: True` on its definition, and the feature that retrieves it is the tool search tool.